**Wildcards in `subject_prefix` for SPIFFE IDs: supported? What if a prefix can't express my pattern?**

A trailing `*` works, and so does an exact value. In an Anthropic federation rule, which maps workload tokens to a service account for the Claude API, `subject_prefix` treats the SPIFFE ID as opaque text. For anything more complex than an exact or prefix match, write a Common Expression Language (CEL) `condition`.

Keep the match as specific as the workload allows. An exact ID such as `spiffe://prod.example.com/ns/inference/sa/worker` names one identity. Widening it to `spiffe://prod.example.com/ns/inference/*` covers everything registered under that path, so do that only if every one of those workloads should map to the same Anthropic service account.